**Cache breakpoints span messages**

A cache breakpoint in Claude prompt caching, the `cache_control` marker placed on a block, is not limited to the message that contains it. Breakpoints span messages: everything up to the marked block gets cached, including earlier messages in the conversation. Assistant messages can be cached in this way just as user messages can. The usual rule still applies, so a follow-up request uses the cache only if all of that content, up to and including the breakpoint, is identical.